Last sprint, a job-listing writer moved most of its Claude calls from US-only processing to global routing. The product manager now asks how much traffic and spending remains on the US side, and the developer is about to add a counter to every call site.

The Usage and Cost Analytics API already answers this: it tracks usage and costs by inference geo. Inference geo is the data residency setting for where model inference runs, set with `inference_geo` on a request or as a workspace default, and its values are `"us"` and `"global"`.

The split matters for the budget. On Claude 4.6 and later models, `"us"` is priced at 1.1x the standard rate for input tokens, output tokens, cache writes and cache reads, while `"global"` uses standard pricing. Remaining `"us"` usage shows that some calls were not moved.